Suppose a tool needs to send a chart image and a long written report to a model, then get a written summary back. That calls for text and image input, text output and a large context window. Claude Opus 5.5 offers that combination: 1M tokens of context, and up to 128K output tokens when it is called through the synchronous Messages API.